**Opening Claude Code from another tool with the task already typed**

Suppose a team wants each ticket in its issue tracker to carry a button that launches Claude Code in the browser with the ticket's description in the input box. The way to build it is a link to claude.ai/code with query parameters attached. Those parameters can supply the prompt text, choose the repositories and pick the environment for the new cloud session, where Claude Code runs on cloud infrastructure. Claude Code calls this pre-filling a session.